`display_width_px` and `display_height_px` define the coordinate space in which Claude's Computer Use API returns click coordinates for a screenshot. Anthropic's May 13, 2026 guidance, covering the Claude 4.6 family and Claude Opus 4.7, points to a constraint on this: the API has internal processing limits on image size. An image over those limits is downscaled before the model sees it. The model then clicks based on a degraded version of the image, while the developer's harness (the code that executes the clicks) expects coordinates aligned to the original resolution.